**I want my linter to run on its own while Claude Code works, without me asking each time. Which feature does that?**

Hooks do. Claude Code uses hooks to automate actions: when it reaches a lifecycle event, it runs what you attached to that event. The action can be your script, an HTTP request, an MCP tool call, a prompt or a subagent. Events include tool execution, session boundaries, prompt submission, permission requests and compaction.

Linting and logging are good fits, because they are side effects that don't need to affect Claude's context. Hooks execute outside the main conversation and load nothing by default. Their context cost is zero, with one exception: if a hook returns output that gets added as messages to your conversation, that output takes up context.